A Claude Tag domain entry, which lets Claude in Slack reach a hostname with no credential, can fail for reasons of port, block or method. The port must be listed if the service listens on something other than 443. An entry with a **Blocked** badge, in any bundle that applies to the channel, may cover the request. The HTTP method must also be allowed: a **Read-only** entry doesn't permit `POST`, `PUT`, `PATCH`, or `DELETE` requests to the host.